**I'd love a little screen where people can see all their email watchers and flip them on or off. Does the demo have something like that?**

Yes. The email-agent demo (anthropics/claude-agent-sdk-demos, TypeScript) calls these watchers listeners, and its design includes a `ListenersPanel` component in `client/components/ListenersPanel.tsx`. It takes an array of `ListenerConfig` objects and shows a row for each: the name, the description if there is one, and a button labeled Enabled (green) or Disabled (gray) according to `listener.enabled`.

Clicking the button computes the new state and tells the server over the WebSocket `ws`:

```typescript
const toggleListener = (id: string) => {
  const newEnabled = !enabledMap[id];
  setEnabledMap({ ...enabledMap, [id]: newEnabled });

  ws.send(JSON.stringify({
    type: "listener_toggle",
    listenerId: id,
    enabled: newEnabled
  }));
};
```

Here `enabledMap` is the panel's local state, keyed by listener ID.